**Freeing capacity before the next round of delegation (Python)**

At most 25 child threads can exist at a time in a Claude Managed Agents (beta) session, and idle ones still count. If an upcoming phase of work needs more subagents, release the places held by threads whose work is complete. Nothing obliges you to do this, and the request works only on an `idle` thread. In the Python SDK the method is `client.beta.sessions.threads.archive`, whose result exposes `status` and `archived_at`:

```python
archived = client.beta.sessions.threads.archive(thread.id, session_id=session.id)
print(archived.status, archived.archived_at)
```